Listing, creating or changing Workload Identity Federation (WIF) service accounts, issuers and rules under `/v1/organizations` on Claude Platform calls for a specific credential. Even a read-only request will not work with an Admin API key. The credential to use is an `org:admin` OAuth token, which the Anthropic SDK and the `ant` CLI send from the `ANTHROPIC_AUTH_TOKEN` environment variable.